Verifier keys for the Access Transparency transparency log (beta) are the public keys that sign its checkpoints, the statements committing to the log's contents. Anthropic's Compliance API serves them in-band from the verifier keys endpoint. In a planned key rotation, the new key joins the list before it starts signing, and earlier keys stay listed. As a result, checkpoints that an organization already holds keep verifying.